To deliver a plugin to all organizations in Claude for Government, add it at the tenant level, since the other level for adding plugins is a single organization. One organization can still override it: by adding a plugin under an identical name, such as a second `acme-skills`, that organization makes its own copy win over the tenant's for its members. Organizations see the tenant's plugins on their own **Plugins** card, listed under **From levels above**.